# Letting Claude adjust after a prompt hook blocks a tool call

Fatima, a game developer, has a Claude Code hook in which a Claude model reviews tool calls. Each time it objects, the turn just ends with a warning, and she has to retype the explanation so Claude can try something else.

Her hook is prompt-based (`type: "prompt"`), and this is its default. When the model returns `"ok": false` on `PreToolUse`, the tool call is denied, the turn ends and the `reason` shows in the chat as a warning line. `PostToolUse` also ends the turn with a warning line by default. Adding `continueOnBlock: true` to the hook hands the `reason` to Claude instead (as the tool error on `PreToolUse`), so the turn carries on:

```json
{
  "hooks": {
    "PreToolUse": [
      {
        "matcher": "Bash",
        "hooks": [
          {
            "type": "prompt",
            "prompt": "Check if this command fits the task. If not, respond with {\"ok\": false, \"reason\": \"what to change\"}.",
            "continueOnBlock": true
          }
        ]
      }
    ]
  }
}
```